**Central monitoring: what does the clinical-trial-protocol skill mean by it?**

In the clinical-trial-protocol skill from Anthropic's anthropics/life-sciences repository, central monitoring is remote, real-time review of data in the electronic case report form (eCRF), looking at quality, consistency and patterns. It uses statistical methods to detect outliers, unusual patterns and potential fraud. The review is risk-based, so it focuses on key data points. The skill lists central monitoring as an approach that a protocol can adopt together with on-site monitoring or instead of it, and it appears in Section 10.7 Clinical Monitoring of the drafted protocol.